The log file of a wine-cellar inventory app fills with whole HTTP response bodies whenever disconnecting a Claude account fails, and once the handler crashed on a reply that wasn't JSON.

The app uses signing in with Claude (beta) and unlinks a sign-in connection, the lasting link to a user's account, by posting to `https://auth.claude.com/v1/oauth/revoke` with Python's `httpx`. With `response` holding the result of that `httpx.post` call, this pattern reports only the status and the error code, which keeps the body out of logs:

```python
if not response.is_success:
    try:
        error = response.json().get("error")
    except ValueError:
        error = None
    code = error if isinstance(error, str) else ""
    raise RuntimeError(f"Revoke failed: {response.status_code} {code}")
```

Catching `ValueError` covers a non-JSON body. The `isinstance` check keeps `error` only when it is a string, so anything else becomes an empty code and the message shows just the status.